How soon will an overnight bulk job on Claude be done? No fixed answer exists, because batch size, current demand and your request volume all shape the wait. Many jobs end well short of the 24 hours that processing might take. Completion is still not guaranteed, and a batch can expire with work left undone. These timing rules describe any Message Batch, the group of Messages requests submitted to the Message Batches API.